# Reference: Apple Health Data and Charts in Claude on iOS

Claude's health features in the iOS app read and analyze data from Apple Health. They are in beta, available on Pro, Max and Ultra plans only, and currently limited to users in the US. Access goes one way: Claude reads the data and cannot write or modify entries.

## Readable data, with permission

| Category | Includes |
|---|---|
| Activity metrics | Steps, distance, flights climbed, active calories, exercise minutes, move and stand hours |
| Workouts | Type (running, cycling, strength, yoga and so on), duration, distance, heart rate data, calories burned |
| Vitals | Heart rate, resting heart rate, heart rate variability (HRV), blood pressure, respiratory rate, blood oxygen |
| Body measurements | Weight, height, body mass index, body fat percentage |
| Sleep | Total sleep time, sleep stages, time in bed, sleep efficiency |
| Nutrition | Calories consumed, macronutrients, water intake, micronutrients (if tracked) |

## Sequence of a request

A health question starts the process, for example "Show me my sleep patterns over the past two weeks." If access has not been granted, Claude requests it, and the user picks an option in the permission prompt. Claude then analyzes the data and gives insights, often with charts.

## Chart types

Results appear as native iOS charts directly in the conversation.

- **Bar charts** compare activity across days or weeks.
- **Line charts** follow trends over time, such as pace, heart rate or weight.
- **Progress indicators** show goals and milestones.

Tapping a chart element brings up more detail about that data point.

## Warning

Claude is not a medical device and cannot provide medical guidance. Always consult a licensed professional.